A real-estate brokerage uploads a listing-writer plugin and gets a `503`. The version exists, but agents cannot use its skills in claude.ai. The response's `error_code` is `registration_pending`.

In the Plugins API on Claude Platform, this error means the files were stored but the server did not finish registering the new version's skills with claude.ai, the step that makes them usable by members. It can come only from an upload to a plugin that is not pinned, pinning being what happens once `served_version_id` is set to a chosen version.

Uploading the same files once more runs the registration again. The developer should expect two side effects. One more identical version is stored, and a single version cannot be deleted. That version is also normally served at once, so members can lose the plugin because of its content scan.